Controlling the network destinations that a Claude Managed Agents session's tools can send to and fetch from rests, in one claude-quickstarts design, on several trust assumptions. NVIDIA OpenShell must enforce its given policy and log its decisions. The Managed Agents API must report truthfully which agent a session has. The operator and the agentpolicy account get full trust on the sandbox host except for widening a ceiling (an agent kind's maximum access), while the policy owner sets what each kind of agent may ever reach. These are the trusted parties in the openshell-policy threat model.